**Claude Managed Agents session budget, `amount` field: dollars or cents? Number or string?**

Cents, and a string. `max_list_cost.amount` holds minor units written as an integer string, so you multiply the dollar figure by 100 and put quotes around it. A hard cap of $25.00 becomes `"2500"`:

```json
"budget": {
  "type": "limit",
  "max_list_cost": { "amount": "2500", "currency": "USD" }
}
```

By the same arithmetic "500" is $5 and "4000" is $40.00, while "25" would be only 25 cents. The currency is always USD and the spend is counted at list price. This object goes in the body of `POST /v1/sessions` when you create the session, which is the only time a budget can be added, and the request carries the beta header `anthropic-beta: managed-agents-2026-04-01`.